Malik knows that the usage notes from his MCP servers take a sizable share of context, but not which server is the wordy one. His workaround has been to disconnect servers one at a time and compare totals.

The TypeScript Agent SDK gives the split directly. On Agent SDK v0.3.304 or later, the `getContextUsage()` response has an `mcpInstructions` field with one `{ serverName, tokens }` entry per connected MCP server that supplies instructions. The array is empty when none does.

```typescript
const usage = await q.getContextUsage(); // q is the Query from query()
for (const entry of usage.mcpInstructions ?? []) {
  console.log(entry.serverName, entry.tokens);
}
```

The `tokens` values are estimates, and they add up to the `tokens` of the `mcp_instructions` row in `categories`. Each `serverName` is the `name` that `mcpServerStatus()` reports for that server, so Malik can line the two lists up.